Before feeding a stack of equipment manuals to an agent, Pradeep wants to know how much context each one will take. He has been guessing from file sizes.

The Anthropic Python SDK returns a real count through `client.messages.count_tokens`, whose result has an `input_tokens` field. The Claude Cookbook context engineering notebook of March 20, 2026 uses it with `claude-sonnet-4-6` and caches results in an in-memory dict so that repeat runs are fast:

```python
import anthropic

client = anthropic.Anthropic()
MODEL = "claude-sonnet-4-6"

_token_cache: dict[str, int] = {}

def count_tokens(text: str) -> int:
    if text not in _token_cache:
        _token_cache[text] = client.messages.count_tokens(
            model=MODEL, messages=[{"role": "user", "content": text}]
        ).input_tokens
    return _token_cache[text]
```

The text goes in as a single user message. A text that has already been counted is answered from the dict without another API call. Pradeep sets `ANTHROPIC_API_KEY` in his environment, calls the function on each manual, and adds up the results.